**Two scopes, two kinds of group call in Claude Enterprise**

Permission to look at groups and permission to change them are separate in the Admin API for Claude Enterprise (claude.ai) organizations. A scope is a permission carried by an Enterprise Admin API key. Group `GET` endpoints need `read:rbac_groups`, while group `POST` and `DELETE` endpoints need `write:rbac_groups`. A key with the read-only `read:org_audit` scope can also call the `GET` endpoints. Claude Console organizations have no group endpoints.

On the read side, `GET /v1/organizations/rbac_groups/{rbac_group_id}` fetches a single group by its ID, and `GET /v1/organizations/rbac_groups/{rbac_group_id}/members` lists the people in it, oldest first. In the Python SDK:

```python
import anthropic

client = anthropic.Anthropic()
group_id = "rbac_group_01UvWxYzAbCdEfGhIjKlMn"

group = client.beta.organization.rbac_groups.retrieve(group_id)
print(group.id, group.name, group.source_type)

members = client.beta.organization.rbac_groups.members.list(group_id, limit=100)
for member in members:
    print(f"{member.user_id}: {member.email}")
```

Every entry in the member list has `type: "rbac_group_member"` along with `rbac_group_id`, `user_id`, `email` and `created_at`. The list includes only people who currently belong to one of the enterprise's organizations. For that reason a page can hold fewer than `limit` entries even though `has_more` is `true`, and a reader of the raw response has to trust `has_more` over the number of rows.

Creating a group crosses to the write side. `POST /v1/organizations/rbac_groups` takes a `name` of 1–255 characters and needs `write:rbac_groups`:

```python
group = client.beta.organization.rbac_groups.create(name="Engineering")
```

The new group starts with no roles and no members. A reporting job that only fetches groups and lists members can run with `read:rbac_groups`, and a job that also creates groups needs the write scope.